A language-tutoring service keeps a cost spreadsheet that multiplies every model's input price by 0.1 to estimate reused lesson prompts. The formula was written for Claude Sonnet 4.6, and the developer is now adding newer models.

Prompt caching on Claude Platform bills a cache read, meaning reuse of already cached prompt content, as a share of the base input price. That share depends on the model:

- 2.5% on Claude Fable 5.2, Claude Mythos 5.2, Claude Fable 5.1 and Claude Mythos 5.1
- 5% on Claude Opus 5.6, Claude Opus 5.5, Claude Sonnet 5.6 and Claude Sonnet 5.5
- 10% on other models, such as Claude Sonnet 4.6

The spreadsheet needs a per-model multiplier. Claude Sonnet 4.6 reads cost $0.30 per million tokens (10% of $3), while Claude Sonnet 5.6 reads cost $0.10 (5% of $2).